**Workload Identity Federation: where it applies**

Workload Identity Federation authenticates Claude Platform calls from code that runs in CI or on a server with an identity provider. It is one of three credential options, chosen by where the code runs. On a developer's own machine, the method is signing in with the CLI. A Developer API key is for cases where neither of those works, such as a tool that needs a key.